**`enforceAvailableModels` and startup checks on Amazon Bedrock**

`enforceAvailableModels` is a setting that an organization places in Claude Code's managed settings. It restricts the startup model checks, which test at launch whether the account can use the planned models, to what the `availableModels` list permits. The restriction also covers the fallback, meaning the model those checks pick when the default isn't available. This use of the setting applies on the Amazon Bedrock Invoke API and needs Claude Code v2.1.287 or later.